A legal operations manager at a logistics company is setting up tools for the litigation team. She wants each review of an incoming demand letter to end with clear choices for the attorney, fitted to that letter.

Anthropic's claude-for-legal repository handles this in the `demand-received` skill of its litigation-legal plugin. The skill tells Claude to close with a next-steps decision tree, a set of branching options defined in the `## Outputs` section of the plugin's CLAUDE.md. The tree has five default branches:

- draft the X
- escalate
- get more facts
- watch and wait
- something else

Claude is told to customize these options to what the triage just produced, since the defaults are "a starting point, not a lock-in." The choice stays with the attorney. In the skill's words, "The tree is the output; the lawyer picks."